**How a workspace loses its External Storage in the compliance feed**

Archiving a workspace detaches its External Storage, and so does an update that clears the storage or swaps it for another. A detach entry in the Claude Compliance API feed can therefore come from archiving as well as from an edit to the storage setting. All of these cases share one activity type at `GET /v1/compliance/activities`, `platform_workspace_external_storage_detached`, where `workspace_id` names the workspace and `external_storage_id` holds the tagged ID of the storage that was removed.